Per-token billing, as Lydia Hallie explains in her August 2026 Claude Code article, really pays for inference. Inference here means the time a GPU, a TPU or whatever hardware hosts the model takes to run the model over the tokens. She names three things that decide how much of that time a token takes: which model is running, whether the token is an input token or an output token, and whether it was cached.